**What the 40,320-minute ceiling means in Claude for Government**

A figure of 40,320 minutes equals 28 days, and it became the upper limit for an idle session in Claude for Government release 2026.11.17.1, replacing a 96-hour limit. A tenant whose administrator had earlier saved something longer than 96 hours saw that number start to apply, capped at 28 days. The setting that holds this value is **Session idle timeout**, which tenant administrators set.